A technical writer is preparing an internal reference for analysts and needs to know how many tools a financial data plugin offers and whether their names follow a pattern that readers can remember.

For S&P - Deterministic Retrieval, the Claude marketplace listing shows 22 tools. Every name begins with `get_`, and most end in `_from_identifiers`, as in `get_info_from_identifiers` and `get_segments_from_identifiers`. Five names do not have that ending:

```
get_latest
get_n_quarters_ago
get_transcript_from_key_dev_id
get_advisors_for_company_in_transactions
get_merger_info_from_transaction_id
```

The first two, `get_latest` and `get_n_quarters_ago`, open the listing's tool list. The writer can state the naming pattern once for the remaining 17 tools of this Kensho-built plugin for S&P Global data and note these five as exceptions.